A "user" message holds the input text in a request to Claude on Google Cloud's Vertex AI. The developer's server places what the person typed inside this message and adds it to the list of messages sent to the API. Its counterpart is the "assistant" message, which carries the generated output text when Vertex AI responds to the server.